After every Claude Tag session that names a Slack thread has been deleted through the Compliance API (beta endpoint, Enterprise plan with the API enabled), that thread's messages can still sit in another session. A session covering an entire channel or direct message may have held those messages and replied in the thread. Deleting it is the way to remove them, at the cost of its work across all threads. In the list of remote sessions, its `slack` field shows `thread_id` as `null`.